**Telling Office agents tool calls apart**

Separating tool calls that read from those that write is done in Office agents traces with values of `read`, `write` and `read_write`, held in `tool.read_write`. The values `first_party`, `mcp` and `server` belong to `tool.owner`, while `server` or `client` appears in `tool.caller`. A tool identifier like `edit_slide_xml`, `get_cell_ranges` or `execute_office_js` is stored in `tool_name`, and the unique ID of one invocation is `tool.id`. All five sit on the `agent.tool_execution` span, which Claude Enterprise organizations and Bedrock, Vertex AI or gateway deployments receive at a custom OpenTelemetry collector.